Publishing image, carousel, Reel and story posts, along with organic Instagram account insights, post insights and comments, is the job of the `instagram` skill in the Claude plugin Windsor.ai for Local Business. On the Facebook side, organic Page and post insights (views, reach, engagement, reactions, follows, video and Reels plays) and replying to, hiding or unhiding comments belong to the skill named `facebook-organic`.